**Q: Who gets the in-house portion of the litigation-legal setup interview, and what is it trying to learn?**

The In-house path of the `/cold-start-interview` skill in the litigation-legal plugin (anthropics/claude-for-legal) runs when the recorded role is `in-house`. Users whose role is `firm-associate` or `solo` skip it entirely.

Its purpose is to capture the frame that counsel triages matters against. That frame has three parts: risk calibration, the dispute landscape, and how the counsel writes. It is recorded once so that every matter intake reads from it. The skill has Claude offer defaults where reasonable ones exist, and for each you can accept the default, edit it, or leave it blank to come back to.